# What stays with Owners on Claude Enterprise: questions and answers

Custom roles on Claude Enterprise plans can carry admin permissions, which open administrative areas to members whose role is set to "Custom." Several tasks fall outside those permissions.

**Can a custom role promote someone to Admin or Owner?**
Generally no. Admin permissions can't grant or revoke the built-in Owner, Admin, or Primary Owner roles. The exception is Owner access (beta), a permission matching the Owner role's admin permissions, which can grant or revoke Owner and Admin. The exception doesn't extend to Primary Owner.

**Who can remove an Owner or change an Owner's role on the Members page?**
Another Owner, a Primary Owner, or a member with Owner access.

**Which admin permission covers API keys?**
API key management isn't covered by admin permissions, and neither are workspace settings or Claude Console administration. These belong to Owners and Primary Owners.

**What about the Compliance API and security keys?**
Compliance API settings and security-key administration are Owner-only.

**Does the Privacy permission include sensitivity labels?**
It doesn't. Privacy, at View or Manage, opens the Data and privacy page in organization settings. Connecting a Microsoft Entra tenant and selecting which labels to block are separate tasks that remain Owner-only.

**Can a delegated admin enable a capability such as web search for the whole organization?**
Organization-level capability settings are governed separately from admin permissions, and an Owner or Primary Owner makes that change. A custom role can grant a capability to its members only after it's enabled at the organization level.